# Design note: a weather agent limited to its own tools (Claude Agent SDK, TypeScript)

**Goal.** The agent answers weather questions through a custom tool on an in-process MCP server and needs no built-in tools.

**Layers.** The Claude Agent SDK treats two questions separately. Availability decides whether a tool appears in Claude's context and is changed with `tools` or a bare built-in name such as `"Bash"` in `disallowedTools`. Permission decides whether Claude Code approves a call and is changed with `allowedTools` or a scoped `disallowedTools` rule such as `"Bash(rm *)"`.

**Availability decision.** We set `tools: []`, which drops every built-in and leaves Claude with only our MCP tools. If the agent later has to read and search local files, `tools: ["Read", "Grep"]` would bring back just those two. The weather tool would stay either way, since MCP tools are unaffected by that list.

```typescript
import { tool, createSdkMcpServer } from "@anthropic-ai/claude-agent-sdk";
import { z } from "zod";

const getTemperature = tool(
  "get_temperature",
  "Get the current temperature at a location",
  { latitude: z.number(), longitude: z.number() },
  async (args) => ({ content: [{ type: "text", text: `...` }] }),
  { annotations: { idempotentHint: true } }
);

const options = {
  mcpServers: {
    weather: createSdkMcpServer({ name: "weather", version: "1.0.0", tools: [getTemperature] })
  },
  tools: [],
  allowedTools: ["mcp__weather__get_temperature"]
};
```

**Annotations decision.** Annotations are descriptive metadata, not enforcement. The finished handler will fetch from a weather API, so `openWorldHint`, which marks a tool that reaches systems outside our process, stays at its default of `true`. `idempotentHint` defaults to `false`. We set it to `true` because repeating a lookup with the same coordinates has no additional effect.